An agent that hits a timeout and quits, hands back a list of remaining steps, or offers to carry on when it could simply proceed is stopping early. Developers who run Claude Fable 5.2 on long jobs with many steps can see this behavior from time to time. Check the effort setting when it appears, because the two levels where Claude Fable 5.2 does it more often are `low` and `medium`.